The `inference_data_privacy` block of `anthropic_beta_workspace`, a resource of the Anthropic Terraform provider (public beta), is managed member by member. Terraform manages only the members that the configuration sets, such as `safeguards_storage` or `transcripts_storage`. If a member is taken out of the configuration, or the whole block is, the workspace keeps the values it has and Terraform plans no change.